**Which clouds support tool search, and why not my Bedrock Converse code?**

*I thought Claude's tool search was either first-party only or worked anywhere on Bedrock. We call `bedrock-runtime` with Converse. Which is it?*

Neither is quite right. The tool search tool, which lets Claude discover and load tool definitions on demand, is available on these platforms:

- Claude API
- Amazon Bedrock
- Claude Platform on AWS
- Claude Models on Google Cloud, both Anthropic managed and Google managed
- Microsoft Foundry

Your setup hits the one condition on that list. On Amazon Bedrock (`bedrock-runtime`), tool search works through the InvokeModel API and not through the Converse API. To use it on `bedrock-runtime`, send those requests with InvokeModel.